The manager review template of the `performance-review` skill, in Anthropic's human-resources plugin, opens with an overall rating of Exceeds, Meets or Below Expectations and a performance summary of 2-3 sentences. After these come Key Strengths, each with a specific example, and Areas for Development, each with specific, actionable guidance. The remaining parts are Goal Achievement, Impact and Contributions, a Development Plan and, last, a Compensation Recommendation.